While sizing a new usage-insights service, a robotics company's developer fills in a capacity spreadsheet with one row: 600 requests per minute. The service will read sessions that ran on engineers' machines and sessions that ran in the cloud.

One row covers only the first kind. In Anthropic's Compliance API, local sessions run on users' machines, and the local session endpoints count solely against the shared limit of 600 requests per minute per parent organization. Remote sessions run in the cloud, and the remote session endpoints carry a second request budget on top of the shared limit.

That second budget is keyed to the parent organization as well, so spreading calls over more keys under the same parent adds no capacity. The spreadsheet needs another row, and the remote reader must expect a 429 from that budget even when the shared limit still has room.